**Q: TRES flagged `negative_balance` on one asset and `missing_fiat` on another. I take it the first one probably means I'm missing incoming transactions?**

That is the usual cause. In TRES Finance financial issues, as described by the tres-cost-basis skill in the TRES Finance plugin for Claude Code, `negative_balance` means inventory went below zero, with more sold than acquired. It usually points to missing inflow transactions.

The other type is a pricing problem. `missing_fiat` means a sub-transaction has no fiat price, which affects the accuracy of the cost basis calculation. It can be resolved with a bulk fiat edit, which writes fiat unit prices for an asset across a date range.